`allowedWorkspaceFolders` changed how it treats a folder whose `mode` is `ro` in Claude Desktop v18.19841.1 (2026-12-01). The app began refusing changes that Claude's file tools tried to make to such a folder. The rule held where Claude Code managed settings apply, either on the computer or on a Linux or macOS SSH host. Setting the folder's `mode` to `rw` lets Claude edit it.